Yuki packages internal tools as single executables. After she adds the option that chains her team's proxy through an upstream one, the program will not start, even on a laptop with a recent Bun installed.

The `--parent-proxy` flag of `srt-proxy`, the HTTP proxy in Anthropic Sandbox Runtime, has two start-up requirements. First, it needs `--ca-fd`, the descriptor that supplies the TLS-termination certificate authority. Without it every request would be refused, so the proxy does not start.

```sh
srt-proxy --lifeline-fd 3 --listen-fd 4 --decider-fd 5 --ca-fd 6 \
  --parent-proxy <url>
```

Second, on Bun the flag needs version 1.4.4 or later. Under an older one the proxy refuses to start with this flag and exits with code 2. For a compiled executable, the version that counts is the Bun that built it, so Yuki checks her build machine.